An organization that moved from the earlier Claude in Slack app may attach a bundle in the Claude Tag admin settings and see no effect in a particular Slack channel. One cause to check is that the channel is still on Legacy. Claude doesn't answer mentions under Legacy, and bundles take effect only in places served by the New version, so the channel's **Claude Tag version** has to be **New**.